**My end-to-end test changes a project tag, pulls a report seconds later and fails because the old value is still there. Is the write being lost?**

That result doesn't show a lost write. With Claude's project tags, a beta feature managed through the Admin API, reports don't necessarily reflect a change right away. For a while after you change a tag, a report can keep showing the previous value, or no value at all. A test that reads the report seconds after the update can therefore fail on timing alone. Check the report again later before you treat it as a bug. If the change isn't recent, timing isn't the explanation, and you should check whether the usage came before the tag, has no project, or belongs to an upgraded project.